**I switched `display` from `"summarized"` to `"updates"` and now most of Claude's streamed thinking deltas are blank. Bug?**

That's expected. On the Claude API, the `display` value decides what `thinking_delta` events contain. Under `"updates"`, text appears only in progress update blocks, and reasoning blocks get an empty string.

The other values differ as follows. With `"titles"`, each event that has text carries one thinking title. With `"omitted"`, you get an empty string, in at least one event. With `"summarized"`, the events carry the summary text, which on some models arrives after the reasoning ends; Claude Opus 5.6 and Claude Sonnet 5.6 work that way.